A journalist named Ingrid is writing about a security approach that vendors keep mentioning in connection with AI agents. She wants to know whether any government has taken it up officially, and whether any has set a deadline.

Anthropic's guide "Zero Trust for AI Agents" answers both questions about that approach, Zero Trust. According to the guide, three national governments have already published Zero Trust guidance: the United States, the United Kingdom and Australia. The US goes beyond guidance by requiring all federal agencies to adopt Zero Trust by 2027. Ingrid needs to keep the scope of that deadline exact in her article. The 2027 requirement that the guide reports applies to US federal agencies, while for the United Kingdom and Australia it says that guidance has been published. She attributes these statements to Anthropic's guide.